The transcription bot is one of the production architectures in the Zoom plugin's `meeting-sdk/linux` skill, which covers headless bots on the Zoom Meeting SDK for Linux. It has five steps. The bot joins the meeting, calls `StartRawRecording`, subscribes to audio, streams that audio to AssemblyAI or Whisper, and generates a real-time transcript.

```
Join Meeting → StartRawRecording → Subscribe Audio → 
Stream to AssemblyAI/Whisper → Generate Real-time Transcript
```